Effort on Claude Haiku 5.5 is the main control for how much the model thinks, and quality, latency and cost move along with it. The model accepts `low`, `medium`, `high`, `xhigh` and `max`. When a Messages API request omits `output_config.effort`, `medium` applies, and `medium` is also the recommended starting level for most work, agentic coding included. Claude Haiku 5.5 is intended for high-volume, latency-sensitive jobs, for example classification, extraction and routing.